**Q: I assumed every blocked connector in Claude Enterprise matches a denied member request, so I was going to work out the blocks from request statuses. Is that safe?**

No. A Connector Request Block, the record that stops members from asking for one directory connector in claude.ai, is independent of a Connector Request's `status`. You can't infer from a request's status whether a block is in place.

A block also doesn't need a request behind it. It can exist for a directory connector that nobody in the organization ever asked for, so some blocks have no matching Connector Request at all. To know what is blocked, read the blocks directly with `GET /v1/organizations/connector_request_blocks` in the beta Connectors API, which is available to Claude Enterprise organizations only.